**Q: My workflow run's thread stopped, was marked failed, and a call I was about to answer vanished. The budget was nowhere near its cap. Expected?**

Yes. In Claude Managed Agents (beta) with async tools, the thread of a workflow run mostly follows the rules for a subagent's thread, but it has a stricter rule for stops. Any stop other than the budget does three things: it fails the thread, it ends the thread's scripts, and it closes the thread's open calls. Calls that wait on you get no protection, which is why the one you were about to answer was closed. A stop caused by the session budget is the exception to this rule.